The access token sent with a flagged message read on the Safety Cases API removes the need for an API key on that request. Among Claude Compliance API errors, this creates a 401 that has nothing to do with a Compliance Access Key or an Admin API key: the read returns 401 when the token is invalid, has expired, or has been revoked. The token is then the credential to examine.